Marcus writes templates for a chat application, and his prompts to Claude Code often include literal text like `:heart:`. Each time he finishes typing it, the text turns into a picture, and a list of suggestions pops up as he types after a colon.

Both behaviors belong to one Claude Code setting, `emojiCompletionEnabled`. It is a Boolean that defaults to `true`. While it is on, typing `:` plus a shortcode in the prompt input shows emoji suggestions, and a completed shortcode such as `:heart:` is replaced with its emoji. Setting it to `false` turns off the suggestions and the replacement together:

```json
{
  "emojiCompletionEnabled": false
}
```

Any settings file can hold the key, so Marcus can put it in `~/.claude/settings.json` for himself or in the project's `.claude/settings.json`.